In the collector at a coworking-space booking service, a `switch` statement sorts incoming audit events by kind, and its default branch silently discards anything unlisted. The developer wonders why colleagues' sign-offs on recommended settings never reach the dashboard, even though the request to Anthropic has no filter.

An unfiltered read of the Compliance API Activity Feed already returns Security posture activities. They arrive with `"type": "org_security_control_attestation_updated"`, a value that this handler was never taught, so the default branch drops them after they are fetched.

A full-feed handler must pass through any activity `type` that it does not recognize. Adding one more case for this type fixes today's symptom, while changing the default branch to store and forward the activity meets the actual requirement. The same pass-through rule covers field values that the handler does not recognize.